An operator who has set up single sign-on can stop a self-hosted Claude Managed Agents server from accepting its server API key at all. The refusal covers all routes, so any admin CLI command that takes the key stops working too. It also has a prerequisite: `auth.issuers` must hold one or more OpenID Connect issuers. The switch is `auth.refuse_server_api_key: true`, which can be set only in the server's YAML settings file. Left unset, it stays `false` and this refusal is off.